**Engineering questions about Thomson Reuters' Claude deployment**

These answers draw on Anthropic's customer case study of Thomson Reuters, which runs Claude in Amazon Bedrock on AWS.

**What architecture supports tax and legal analysis?**
Thomson Reuters built a comprehensive Retrieval-Augmented Generation architecture with Claude. RAG means that retrieved documents are passed to the model as material for its answer. Complex contracts and tax documents are processed on AWS Global Cloud Infrastructure.

**How is accuracy maintained?**
The case study says the company keeps accuracy rigorous through expert validation.

**Which Claude models did the company deploy?**
It assigned models by workload across its product suite: Claude 3.5 Sonnet for more complex analysis and Claude 3 Haiku for rapid processing.

**Did it use any particular Claude features?**
Yes. It implemented prompt caching, a way of reusing repeated prompt content, for efficient processing. CTO Joel Hron said, "We've been able to leverage a number of Claude's features, such as prompt caching, for features we've been deploying."

**How quickly can engineers try a new model?**
Hron said, "Amazon Bedrock lets us test new models the day they're released. It's essential to our development process." The case study adds that this rapid testing and deployment happens while strict security standards are maintained.

**What else does running on AWS offer?**
Hron said engineers can leverage data easily and rely on AWS playbooks they already have. On security and governance, he said the setup helps Thomson Reuters be more transparent with customers about how it is controlling AI. He also noted that Thomson Reuters is a very close partner of AWS.